**We're building an agent that summarizes fetched web pages and third-party tool output. How do we cut the chance that injected instructions leak files?**

In Claude Managed Agents (beta), a prompt injection hidden in web content, tool output, repository files or other untrusted input could use the sandbox's allowed hosts to copy files out. Two steps reduce the risk. First, set the `bash` tool's permission policy to `always_ask` or `auto`. Second, if the environment specifies no `packages`, keep `allow_package_managers` at `false` and put only the hosts the agent needs in `allowed_hosts`. A narrow environment in Python:

```python
environment = client.beta.environments.create(
    name="summarizer",
    config={
        "type": "cloud",
        "networking": {
            "type": "limited",
            "allowed_hosts": ["news.example.com"],
            "allow_package_managers": False,
        },
    },
)
```